Anthropic's Founder's Playbook says the threshold for leaving a startup's Scale stage will typically take one of three forms. One is sustainable profitability at a scale that no longer requires external capital, another is IPO-readiness (being prepared for an initial public offering), and the third is acquisition. Whichever form applies, the guide lists the same requirements: growth that is systematic and auditable, a product moat that stands up under scrutiny, and an organization that is operationally mature and sustainable.